**Q: I assumed we'd have to verify our domain again and redo single sign-on once Claude Enterprise drops the Standard and Premium seats. How long should I block out for that?**

None, as neither needs redoing. SSO (single sign-on) configuration and domain verification are org-level settings in Claude Enterprise, and the migration from Standard/Premium seats to Claude Enterprise seats leaves them completely unaffected. Your organization stays the same one, with the same UUID.

The identity work worth scheduling is SCIM provisioning, if you use it. Before migrating, confirm that all your Claude Enterprise users are listed in your identity provider and that every group needing seats appears in the Enable group mapping table. After the seats convert, confirm that any group mappings reference the new seat type.